Turning Arbitrum on and Polygon off in TRES Finance can happen in a single bulk call, by passing a list like `[{ platform: ARBITRUM, enabled: true }, { platform: POLYGON, enabled: false }]` as `platformCollectionStatuses` and reading back `success`. For this kind of plain enable or disable, the tres-settings-management skill of the TRES Finance plugin for Claude Code says not to use `setPlatformSettings`. The mutation it names for the job is `setPlatformCollectionStatus`.